A birdwatching log app is moving to a fresh Google Cloud project, and the developer's teardown checklist for the old project includes "delete the encryption keys." One of those Cloud KMS keys is attached to the Claude Platform workspace behind the app's species-identification chat.

That key has to come off the checklist. It serves as a customer-managed encryption key (CMEK), meaning a key you hold in your own cloud account that protects your data in Claude. If it is deleted, Anthropic has no way to recover the data it protects. Pointing the workspace at a new key beforehand isn't possible either, because an attached key can't be removed or replaced.

The risk is identical on Claude Enterprise, where the key is added to the whole organization: deleting it leaves the protected data unrecoverable by Anthropic.